**Weird one: Claude pulled findings from one of our public Slack channels an hour ago, and now it tells me "I can't access that channel." Did someone revoke its access?**

Usually nothing changed. Claude Tag (Claude in Slack) reaches a public channel in two ways. It can search one without being a member, but reading the channel directly requires an invite. So one reply can include findings from search while a later attempt at a direct read is refused. To allow direct reads, type this in the public channel's message box, not in a thread reply:

```
/invite @Claude
```

Then ask your question again in a new thread.